A platform administrator at a logistics company runs a script that relabels every container of agent memories in her workspace. Most calls succeed, but a few come back with HTTP status 400, and those few belong to projects that were shelved months ago.

The script calls the Claude API's beta Update a Memory Store endpoint, `POST /v1/memory_stores/{memory_store_id}`. A memory store is a named container for agent memories, and the `memory_store_id` path parameter is the ID of the store to update, a string of the form `memstore_...`. When that ID points to an archived store, the request fails with status 400.

For each failing ID, she should check whether the store was archived, and she should leave archived stores out of the script's list. The value in the path has to be the `memstore_...` ID.